Watching for failed requests would catch only three of the four breaking changes that came with a move away from Claude Fable 5.1 in the November 9, 2026 launch. The fourth returned no error at all. If code switched a conversation from Claude Fable 5.2 or Claude Mythos 5.2 to a different model, the API dropped the thinking blocks that these models had produced, because no other model read them.